Some applications edit earlier turns, tools, or the system prompt and would rather lose the affected thinking blocks than have a Claude Fable 5.2 request rejected. The Message Batches API drops such blocks by default, but the Messages API does so only when asked. To opt in, send the `thinking-binding-controls-2026-08-01` header, since the option is in beta, and give `thinking.block_binding.prefix_mismatch_behavior` the value `"drop_block"`.